**My long-running agent forgot a rule I gave it hours ago. Can I stop that from happening?**

I'm building an agent on the Claude API that uses compaction. After a few hours it ignored an instruction from my first message.

**Answer:** Compaction replaces your agent's older messages with a summary written by Claude. The summary keeps the gist of the work, but it can leave out a detail the agent needs later, and a rule set at the start is a typical example. The fix is the memory tool, which lets Claude save notes in files. Those files sit outside the conversation, so compaction doesn't touch them and Claude can read the rule again afterward. Memory returns only what was saved, so tell Claude to save your rules there.